**Three inputs for sizing a trial that measures a mean change**

Sizing a trial with a continuous primary endpoint, such as a mean reduction in systolic blood pressure at 6 months, takes three answers from the user: the expected mean difference between groups (the effect size), the expected standard deviation, and a choice between superiority and non-inferiority. Claude offers starting figures for the effect size and the standard deviation, drawn from similar trials found in Phase 1 of the skill's workflow, and the user either confirms them or supplies others. The questions are set out in Step 4 of the clinical-trial-protocol skill in Anthropic's life-sciences repository.